Three colleagues approved Sam's 60-file refactor, and the **Claude Approvals** check failed anyway. Claude's review had ended with no answer, and the policy in `.claude/approvals.yml` reads that classifier in a rule's own condition:

```yaml
# under rules
  - purpose: "A large change with a failed review takes three people."
    paths: ["src/**"]
    if: "pr/files_changed > 50 AND claude/code_review = fail"
    verdict: { claude: comments, seats: 3 }
  - purpose: "Every change takes two people."
    paths: ["src/**"]
    verdict: { claude: comments, seats: 2 }
```

In Claude Approvals, a comparison with no answer in a rule's own `if` fails the check, whoever approves, unless another part of the condition settles it. With 10 files, the first part would be false and would settle the condition. With 60 files, it can't.

An `override`'s `if` behaves differently. With no answer there, Approvals stops reading at that override and applies the rule's own verdict.